**Traditional software and AI agents compared, according to The 2026 State of AI Agents Report**

Anthropic's 2026 State of AI Agents Report draws a line between two kinds of software. The difference turns on whether the system waits for a person or proceeds on its own.

| | Traditional software | AI agents |
|---|---|---|
| Basic behavior | Waits for human input | Act autonomously |
| What the report says they do | Described only as waiting for input | Reason through problems, make decisions and take action |

The report also marks out the range of work that agents handle. One end of that range is multi-step coding workflows. The other end is cross-functional business processes, that is, processes that involve more than one function of an organization. In the report's words, agents handle "everything from multi-step coding workflows to cross-functional business processes."

A second contrast in the report concerns time. It stated that agents had earlier been experimental technology, and that over the preceding several months they had become infrastructure used by enterprises in production. So the report separates agents both from conventional programs and from their own recent status as experiments.

To learn how organizations were actually using this kind of software, and where they saw opportunity in 2026, Anthropic ran a survey with Material, a research firm. More than 500 technical leaders took part, all in the United States, spread across industries and company sizes.